**Java SDK imports for `JsonValue` and `StreamResponse`?**

*`com.anthropic.core.JsonValue` compiles. `com.anthropic.core.StreamResponse` doesn't. Why?*

`StreamResponse` sits in a subpackage, so its full name is `com.anthropic.core.http.StreamResponse`. The JSON-related types of the Anthropic Java SDK, namely `JsonValue`, `JsonField` and `JsonSchemaLocalValidation`, are directly in `com.anthropic.core`. The working imports look like this:

```java
import com.anthropic.core.JsonField;
import com.anthropic.core.JsonSchemaLocalValidation;
import com.anthropic.core.JsonValue;
import com.anthropic.core.http.StreamResponse;
```

Your failing line lacks only the `http` segment. A wildcard such as `com.anthropic.core.*` would pick up the three JSON types but miss `StreamResponse`, since Java wildcards don't include subpackages, so give that class its own import when you work with the Claude API from Java.